**A sales rep left her tablet in a taxi, and I've already killed her Claude Enterprise sessions. A coworker says whoever finds it could still get back in. How?**

Your coworker is right if her identity provider account is untouched. The identity provider is the service your company uses for sign-in. Whoever holds the tablet can sign in to Claude again through the identity provider session on that device, or through her mailbox.

That is why the identity provider comes first in a lost or stolen device response. Sign her out there, or disable her account there, and only then end her Claude sessions with `POST /v1/organizations/users/{user_id}/sign_out` (in beta) or the **Sign out everywhere** action in claude.ai organization settings. Since you skipped that step, do it now.